**Can someone show a working Python request where pages that Claude's code already digested are omitted from what I get back?**

Add `response_inclusion` to the web fetch entry in the `tools` array of a Messages API call:

```python
client = anthropic.Anthropic()

response = client.messages.create(
    model="claude-opus-5-6",
    max_tokens=4096,
    messages=[
        {
            "role": "user",
            "content": "Fetch the content at https://example.com/research-paper and extract the key findings.",
        }
    ],
    tools=[
        {
            "type": "web_fetch_20260318",
            "name": "web_fetch",
            "response_inclusion": "excluded",
        }
    ],
)
```

The tool type has to be `web_fetch_20260318` or newer. With `"excluded"`, fetch results that a completed code execution call consumed in the same response are left out; the default, `"full"`, keeps them. Expect complete results anyway for direct fetch calls and for code execution calls that paused before completing. Token usage stays the same either way.